Two configurations of a Claude-powered app finish an eval, and one looks cheaper. That gap means something only if each arm, or tested configuration, was served by the model it is labeled with. The config cannot settle this, since it records the request and not the outcome. So the eval harness takes the model id from what the Claude API returned and stores that value with the arm, a step called verifying serving identity.